A marketing analyst opens Claude Desktop on Monday and finds that last month's chats are gone from the history. Over the weekend, IT moved the company's laptops off the Enterprise Admin Console and back to a managed profile, the device-level configuration delivered as a macOS configuration profile, a Windows registry policy, or a Linux settings file. She fears the work was deleted.

It wasn't. Conversations created while the device used the console's configuration stay on the device. They just don't appear in the app's history once the device runs under the profile. To get them listed again she needs her administrator, who can let users import those conversations by setting `claudeAiImport` with `enabled` set to `true` in the profile.